**`~/.claude/projects/` in Claude Code**

`~/.claude/projects/` is where Claude Code keeps auto memory, the notes that Claude saves from one session to the next. Four kinds of information go into those notes: your role and preferences, corrections you give Claude, project decisions, and where to find information outside the project. The directory is divided by project. Every project receives a memory directory of its own, and the repository path is the key that identifies it.